Contacting support is the right step when a self-hosted Claude Managed Agents (beta) worker that both polls and runs sessions in one process still fails work items for a missing token. Before that, rule out the cause in your own code: not forwarding the item's per-session `secret` (C# and Go: `Secret`) to the worker. The other possible cause is an organization for which memory stores on self-hosted sandboxes are not enabled. Both produce the log text `the work item carried no sessions token`, or `ErrSessionMemoryNoToken` in Go.